Developer Noor has Claude drafting a plugin that spans several Markdown files. Reviewing it, she spots fixes in three different files. Her habit is to send one message per fix and wait for each reply.

Claude lets her batch these. When Claude drafts content across multiple Markdown files, such as a skill or plugin, you can leave edit requests in several files before submitting anything. In a Markdown document, an edit request is made by highlighting text, clicking "Edit with Claude," and typing the change you want.

Noor moves through the three files and leaves her requests. Each request is added to her next message, and the file list shows how many are waiting in each file, so she can check that nothing was missed. When she sends the message, Claude applies the whole batch in one pass.